The system prompt is the most reliable place to tell Claude which language to answer in. An instruction placed there remains stable through every turn of a conversation. Without such an instruction, Claude infers the response language from the conversation itself. For production applications on Claude Platform, Anthropic advises stating the target language explicitly, with a system prompt line such as "Always respond in French, regardless of the language the user writes in."